A developer who fixes a bug in a Model Context Protocol (MCP) repository with help from Claude Code, Codex or another AI tool is doing something the project encourages, as long as they say so. The same holds for generating code or evolving a feature: AI help of any kind has to be declared. Only trivial edits, for instance correcting a typo or adjusting spacing, can go without a disclosure. The document that both welcomes AI tools and requires this transparency is the MCP AI Contribution Policy.